Marcus wrote a deploy script that greps terminal output for phrases like "unauthorized" to work out why an MCP server check failed, so the script depends on exact wording. The MCP Inspector CLI gives him two sturdier signals. Each non-zero exit code maps to a stable failure class, such as `3` for authentication or `4` for an unreachable server, which lets a script branch on the cause without scraping prose.

On any non-zero exit the CLI also writes one JSON line, the error envelope, to stderr:

```json
{"error":{"code":"auth_required","message":"Unauthorized","status":401,"url":"https://api.example/mcp"}}
```

Since the envelope occupies a single line, Marcus can merge stderr into stdout, keep the last line and parse it:

```bash
mcp-inspector --cli https://api.example.com/mcp --transport http \
  --method tools/list 2>&1 | tail -1 | jq .error
```